`max_uses` on the web fetch tool is measured against a turn, which in the Claude Messages API may be longer than one request. Two kinds of request extend the current turn: one that resumes after `pause_turn`, and one whose last message holds nothing but `tool_result` blocks. In either case, fetches already made in the turn still count toward the limit, apart from those Claude ran from code execution through dynamic filtering. Turns resumed with a resumption token (Resumable Messages, beta) are the exception, with the limit applied per request.